**A partner company sent us a captured Claude API conversation. I replayed it with our key, the thinking blocks were dropped, and there's no diagnosis. What's wrong with their harness?**

That result can't tell you. When a capture produced by one organization is replayed from another, its thinking blocks still get dropped, but the drop is not diagnosed. It reveals nothing about whether the harness edits history, which is what the preserved-thinking prefix check looks for. For a replay that means something, use an API key belonging to the organization that produced the capture. Here that means your partner's organization has to supply the key or run the replay.